**Q: Testing turned up a way past the restrictions in our Claude-powered invoice sorter, and the real fix needs a rewrite we can't start soon. I assume we keep our non-promptable status since we plan to fix it?**

That assumption doesn't hold. A non-promptable offering on Claude Platform depends on limits that your product enforces on what end customers can send or see. When a gap in a limit can be fixed promptly, fix it. When it can't, treat the offering as promptable.

A rewrite that you can't start soon puts the invoice sorter in the second case, so the requirements for promptable offerings apply to it. Anthropic's page "Requirements for promptable and non-promptable offerings" lists what a promptable offering requires.